Keep a record of the credential edits you make to a Docker Compose deployment of self-hosted Claude Managed Agents, since you will enter them again at upgrade time. The record should cover extra names under the `cma-server` service's `environment:` list and extra mount lines under `x-server-mounts`. Both have to be in place before the new release's stack starts. They don't carry over, because they live in the file that an upgrade replaces: `docker-compose.yml`.